**Q: Funny result today: I ran variant A of my Claude API eval, then variant B, and B came out cheaper and faster. They're pretty similar setups. Should I believe it?**

Check the cache numbers first. If one variant ran against a warm cache (many of its input tokens were read from the cache) and the other ran cold, part of the cost and latency gap comes from the order you ran them in.

Look at the cache-read tokens in each response's `usage` block and work out the cache-read share for A and for B. The cache hit rate has to be comparable across variants for the comparison to reflect the variants themselves. Where the share differs materially, flag that comparison in your results so nobody takes the gap at face value.